**Confirming that the `ant` CLI is routed to Bedrock**

An `(active)` mark on the `Bedrock` row tells you that the `ant` CLI will send its Claude requests to Amazon Bedrock, and not to a destination chosen by a higher-priority setting such as `ANTHROPIC_AUTH_TOKEN` or `ANTHROPIC_PROFILE`. For the check to match your real call, apply the identical region setting to both. The row appears in the output of `ant auth status`, shown here for requests that use `us-west-2`:

```bash
ANTHROPIC_BEDROCK_REGION=us-west-2 ant auth status
```